**My Claude API stream flows smoothly for text, then seems to stall while the model is calling a tool. Is my connection dropping?**

Not necessarily, because pauses there can be normal. A delta is an incremental update in a streamed response, and the two kinds differ. Text deltas are simple text updates. The tool_use deltas carry partial JSON strings for the `input` field. There may be delays between tool_use streaming events because the model emits one complete key-value pair at a time.

That description appeared in the recorded evaluation of the Claude Cookbook retrieval augmented generation guide, published July 2, 2024, so it reflects the streaming behavior documented at that date.